A staff attorney at a clinic that helps artists has no partners and no general counsel. Her work goes up to a supervising attorney. A friend at a public agency answers to officials within his office. Each doubts that a setup built for firms will ask the right things.

In the ip-legal plugin from Anthropic's claude-for-legal repository, both would pick "Government / legal aid / clinic" as their practice setting during the cold-start interview, the skill that writes the practice profile. That option asks about supervision structure and any restrictions on the practice. The skill then splits the two cases. Legal aid and clinic users are routed toward supervision-model questions: who supervises, and when a matter goes up to the supervising attorney. For government users, the skill tells Claude to adapt the questions to the approval chain inside the agency or office.